`inline_agents: {"type": "disabled"}` keeps a Claude Managed Agents coordinator (beta) to the agents you listed. It is the right value when the roster exists to pin cheaper workers or narrow tool sets. Set it under `subagents`, and, when dynamic workflows are on, under `workflows` too, naming the same workers in `workflows.predefined_agents`. This Python fragment of a `multiagent_20261001` block does both:

```python
"subagents": {"type": "enabled", "predefined_agents": [reviewer.id],
              "inline_agents": {"type": "disabled"}},
"workflows": {"type": "enabled", "predefined_agents": [reviewer.id],
              "inline_agents": {"type": "disabled"}},
```